# Questions and answers: how far to trust a research finding

These answers reflect the synthesize-research skill in Anthropic's product-management plugin, published in the anthropics/knowledge-work-plugins repository on GitHub.

**What makes a finding strong?**
Support from multiple sources and methods makes it much stronger than support from a single source, according to the skill. Combining data sources this way is called triangulation.

**What forms does triangulation take?**
There are three. The methodological kind asks the same question by different methods, such as interviews plus a survey plus analytics. The source kind applies the same method to different participants or segments. The temporal kind makes the same observation at different points in time.

**What if the sources point different ways?**
The skill finds that interesting, because the disagreement may reveal different user segments or contexts.

**When a survey is one of the sources, what should be checked?**
Five things are examined: the response rate, since a low one may introduce bias; the distribution of answers; segmentation, since aggregates can mask important differences; statistical significance, which calls for caution about small differences in small samples; and a comparison with industry benchmarks or previous surveys.

**Which errors weaken survey evidence?**
The skill lists five. Analysts report averages with no distribution. They ignore non-response bias, though non-respondents may be systematically different. They read too much into small differences, and the skill calls a 0.1 point change in NPS (Net Promoter Score) noise rather than signal. They treat Likert scales (ordered agreement options) as interval data, although the step from "Strongly Agree" to "Agree" is not necessarily equal to the step from "Agree" to "Neutral." And they confuse correlation with causation in cross-tabulations.